During an outage, an on-call engineer runs several quick shell checks from inside Claude Code. Claude comments after each one, but she wants to gather disk usage, process lists, and logs first, then ask a single question.

She runs those checks with the `!` prefix in the input box. By default, Claude Code adds a command's output to the conversation and Claude replies to it. The `respondToBashCommands` setting, a Boolean that defaults to `true` and works in any settings file, changes that:

```json
{
  "respondToBashCommands": false
}
```

With `false`, Claude Code adds the output to context without a reply. She can run three or four `!` commands in a row and then ask Claude about all of the results together. Setting the key back to `true` restores a reply after each command.